**Declined attempts in server-side fallback**

A declined attempt is a model's try at a request that ended in a refusal. In server-side fallback, the beta Claude API feature that retries such requests on another model, the timing of the decline decides the billing:

- **Partway through its output:** the attempt is always billed.
- **Before any output:** the attempt is billed only when its category is one of the billed categories.

When a charge applies, it uses the prices of the model that declined.